Compliance and long-term security improvement are the two reasons to ask whether a coding agent incident can be pieced back together. A vendor that replies "Logs are available on request" has answered weakly. A strong reply offers export of session telemetry, an audit API (Enterprise), and known gaps that are named. Anthropic makes this the incident reconstruction question in its November 23, 2026 article, "The enterprise guide to securing coding agents."